A team building a codebase assistant imports a byte-size constant from the agent toolset module of the `anthropic` Python SDK and reuses it in their own file checks, so that they do not hardcode a number. After the upgrade from 0.x to 1.x, the import fails and one engineer proposes pasting in a literal value.

No literal is needed, because the constant still exists under a new name. In 1.x, `anthropic.lib.tools.agent_toolset.READ_MAX_BYTES` became `anthropic.lib.tools.agent_toolset.DEFAULT_MAX_FILE_BYTES`. The module path is the same, and the change is a pure rename.

```python
# Before (0.x)
from anthropic.lib.tools.agent_toolset import READ_MAX_BYTES

# After (1.x)
from anthropic.lib.tools.agent_toolset import DEFAULT_MAX_FILE_BYTES
```

The old name is removed, so code that still uses it breaks. The team updates the import and every place that refers to `READ_MAX_BYTES`.